**Is it right that the Dropbox plugin goes both ways, so Claude can read my files and also put its output back into Dropbox?**

Yes, that is right. The Dropbox plugin for Claude lets Claude read and summarize file content, and it lets Claude save generated content and outputs directly back to Dropbox. The reading side carries one condition: the plugin's marketplace listing says "Read and summarize supported file content," so the feature applies to supported files. In practice, you could ask Claude to summarize a supported document from your Dropbox account and then have the summary that it wrote saved to Dropbox, without leaving Claude.